**What does a good MCP error message look like in a Claude Code plugin? Mine just passes along the status code.**

A bare status code is the poor example in Anthropic's plugin-dev toolkit. The tool-usage guide in its mcp-integration skill shows "Error: MCP tool returned 403" as a poor message, one that only relays a raw code from the MCP (Model Context Protocol) tool. Its good example says what failed and lists things for the user to check: being logged in, having access to the workspace, and the project existing.

```
❌ "Could not create task. Please check:
   1. You're logged into Asana
   2. You have access to workspace 'Engineering'
   3. The project 'Q1 Goals' exists"
```